Keeping committed tokens per minute free for customer-facing calls, while an internal reporting job runs through the same organization, takes an explicit opt-out on the Claude Messages API. An organization that holds a Priority Tier commitment, the legacy arrangement for prioritized capacity, has its requests use that tier by default. The reporting job's requests should therefore say that they want standard capacity alone, by setting the `service_tier` parameter to `"standard_only"`. Those calls then run at standard tier with best-effort availability and leave the Priority Tier capacity untouched.